# Walkthrough: following one GitHub Actions JWT through a federation rule

In Workload Identity Federation (WIF) on Claude Platform, a federation rule (`fdrl_...`) is the link between a federation issuer (`fdis_...`, a registered OIDC identity provider) and a service account (`svac_...`, a non-human identity). This Python call, made with an `org:admin` OAuth token, creates such a rule:

```python
rule = client.organization.federation.rules.create(
    name="gha-deploy",
    issuer_id="fdis_01ABCDEFabcdef0123456789XY",
    match={
        "subject_prefix": "repo:my-org/my-repo:ref:refs/heads/main",
        "claims": {"repository_owner": "my-org"},
    },
    target={
        "type": "service_account",
        "service_account_id": "svac_01ABCDEFabcdef0123456789XY",
    },
    workspace_id="wrkspc_01JwQvzr7rXLA5AGx3HKfFUJ",
    oauth_scope="workspace:developer",
    token_lifetime_seconds=600,
)
```

Here `client` is `anthropic.Anthropic()`. Now picture a deploy job that holds a JWT and wants a token.

1. **Who issued the JWT?** The rule concerns JWTs from the issuer named in `issuer_id`, which in this case is registered for GitHub Actions.
2. **Does the JWT satisfy `match`?** The object pairs a `subject_prefix` that names the main branch of `my-org/my-repo` with a `claims` entry that sets `repository_owner` to `my-org`. A deploy from that branch qualifies. A JWT that fails the match conditions cannot mint a token through this rule.
3. **Who does the minted token act as?** It acts as the `target`, written as a `type` of `service_account` plus a `service_account_id`.
4. **On what terms?** The rule sets `oauth_scope` to `workspace:developer` and `token_lifetime_seconds` to `600`.
5. **Where?** The `workspace_id` enabled the rule in that workspace at creation. The service account must also be a member of a workspace before federated tokens can act in it. Membership in the organization's default workspace is implicit, and other workspaces need an explicit membership.